The Mail reference of the Zoom plugin, a partner-built Claude plugin in Anthropic's knowledge-work-plugins repository, gives two addresses for the Zoom Mail API. One is the base URL for requests, and the other is the canonical OpenAPI JSON document that describes the Mail endpoints.

```
Base URL:     https://api.zoom.us/v2
OpenAPI JSON: https://developers.zoom.us/api-hub/mail/methods/endpoints.json
```